Google Drive is a listing in the Claude marketplace, found at claude.com/marketplace/plugins/google-drive. It connects a user's Google Drive to Claude. Once that connection is made, the listing says Claude can search through documents, read the contents of files, upload new files and analyze the user's data. The listing carries the tagline "Search, read, and upload files instantly."